Dana wants to trim her Claude prompt, which has grown long, but she worries that some dull-looking rule matters.

A smoke eval, a few test cases run on each pull request as a required check, catches that. In Claude Academy's August 2026 example, an engineer at the fictional consultancy Meridian dropped two rules from a prompt that reads project reports. One said to return null when a report gives no top risk. The other had Claude quote the line the risk comes from before answering.

The smoke eval, on Claude Haiku 4.5, scored 80%, below the 88% threshold, because the model named a risk in two reports that had no risk section. The check blocked the merge until the prompt was fixed, so no customer saw the broken version. Results will differ on newer models. Dana can set up the same check before she cuts anything.